**A 64-character limit and three required annotations**

Sixty-four characters is the longest a tool name can be if an MCP server is to pass review for the Anthropic Directory. A second pass/fail check concerns annotations, the metadata attached to a tool: each tool has to carry `title`, `readOnlyHint` and `destructiveHint`, because auto-permissions in Claude are determined by them. Both requirements appear under "Anthropic Directory hard requirements" in the tool-design reference of the `build-mcp-server` skill from the `mcp-server-dev` plugin, which points to https://claude.com/docs/connectors/building/review-criteria for the complete criteria.